**Q: I like to know what a workflow will do before I start it. Could you walk me through, in order, what happens during the operations and statistics step of Anthropic's clinical-trial-protocol skill?**

That is Step 4 of the skill, found in the life-sciences repository, and it lists seven actions:

1. Verify that Step 3 is complete.
2. Perform the sample size calculation, asking the user for parameters and running the calculator script.
3. Read the protocol template (identified in the metadata) and the shared guidance.
4. Synthesize the operational and statistical content for Sections 8-11.
5. Write Sections 8-11 to `waypoints/04_protocol_operations.md`.
6. Concatenate all protocol sections into `waypoints/02_protocol_draft.md`.
7. Update the protocol metadata and the intervention metadata.